To learn what a user is bringing to a research synthesis, Claude is told to ask about four things: the kind of research (for example usability tests, sales call notes, support tickets, analytics, surveys or interviews), the number of participants or sources, any particular hypothesis or question under investigation, and the decisions the work will feed. The instruction comes from step 1 of synthesize-research, a skill in the product-management plugin of Anthropic's anthropics/knowledge-work-plugins repository.